Dispatchers at a taxi company rely on a Claude-powered call summarizer all day, so retiring its long-lived API key cannot involve a pause. Workload Identity Federation, which gives the workload short-lived Anthropic tokens in exchange for its identity provider's JWT, can be adopted without downtime in four steps:

1. Configure federation alongside the key. Confirm that the federation rule (the match conditions for incoming JWTs) matches the workload's token, and leave `ANTHROPIC_API_KEY` set.
2. Run `ant auth status` inside the workload. The key still wins here because it ranks above the federation tiers.
3. Unset `ANTHROPIC_API_KEY` wherever it is injected: CI secrets, container environment and shell profiles. Rerun `ant auth status` and confirm that federation now wins.
4. Once the summarizer is running on the federated token, delete the key on the API keys page in the Claude Console, `platform.claude.com/keys/api-keys`.